**`TextBlock` and `ServerToolUseBlock` in web search responses**

`TextBlock` and `ServerToolUseBlock` are two of the block types in a response where Claude uses its built-in web search tool (`web_search_20250305`), as taught in the Claude Academy course "Claude with Google Cloud's Vertex AI". A `TextBlock` holds Claude's explanation of what it is doing. A `ServerToolUseBlock` shows the exact search query that Claude used. The first is Claude's own commentary, while the second records the wording of the search itself.